An HTTP 401 from `npm install` that persisted even with `--registry https://registry.npmjs.org` was one setup problem met when deploying the Long-Horizon Coding Agent demo to a new AWS account. A lock file's `resolved` fields win over the registry flag, and in this project those URLs led to an internal npm registry. The file responsible was the checked-in `infrastructure/package-lock.json`. `LEARNINGS.md` advises removing it so that npm rebuilds it from the public registry:

```bash
rm infrastructure/package-lock.json
cd infrastructure && npm install
```